The payroll-prep skill in Anthropic's Small Business plugin has a rule for shifts with unknown hours: Claude is told to state on the run sheet, the summary the owner reviews before approving payroll, what the person's gross pay excludes. In the skill's example, a flag about a missing clock-out is followed by the words "Gross above excludes that shift." The reason given is that without such a statement the number reads as final, and the owner approves an incomplete check.